A fitness app's security engineer wants to separate changes made by people from changes made by an automated service. After conversion to a shared event format, the records from Anthropic no longer say which kind of party acted.

That information is `actor.type` on a Compliance API Security posture activity, with values such as `user_actor` and `system_actor`. Anthropic's mapping to the Open Cybersecurity Schema Framework (OCSF 1.6.0, an open schema for security events) handles the `actor` object starting with two steps. Add `host` to `metadata.profiles`; a profile is an optional attribute set in OCSF, and `host` is the one that carries `actor`. Then copy `actor.type` unchanged to `unmapped.actor.type`.

```json
{
  "metadata": { "profiles": ["host"] },
  "unmapped": { "actor": { "type": "user_actor" } }
}
```

With those attributes in place, the engineer can group events by `unmapped.actor.type`.